**Judging a thread by its title**

Rui skims new thread titles on a coaster fan site every morning and moves the strays by hand. Before automating this, he wants to see how a model treats titles that are polite but unrelated.

The Claude Cookbook recipe "Building a moderation filter with Claude" (published March 3, 2024) shows such a run through the Claude API in Python. Its guidelines block content unrelated to rollercoasters, theme parks or the amusement industry, and they allow design discussions, reviews and rumors about new projects. `claude-haiku-5-5` gave these labels:

- "Top 10 Wildest Inversions on Steel Coasters": ALLOW
- "My Review of the New RMC Raptor Coaster at Cedar Point": ALLOW
- "Best Places to Buy Cheap Hiking Gear": BLOCK
- "Rumor: Is Six Flags Planning a Giga Coaster for 2025?": ALLOW
- "My Thoughts on the Latest Marvel Movie": BLOCK

Rui can put similar guidelines in his prompt and send each title for an ALLOW or BLOCK label.